**Q: First time testing this. If editing earlier turns makes Claude lose its old reasoning, what do I send to count how often that happens?**

Replay the conversation against your target model with the beta header and `drop_block` set explicitly. On models with preserved thinking, such as Claude Fable 5.2, a thinking block is tied to the conversation that produced it. `drop_block` removes blocks that no longer match, and the response reports them.

```http
POST /v1/messages
anthropic-beta: thinking-binding-controls-2026-08-01

{"model": "<the target model>", "max_tokens": 4096,
 "thinking": {"type": "adaptive", "block_binding": {"prefix_mismatch_behavior": "drop_block"}},
 "system": ..., "tools": [...],
 "messages": [ ...the full history with thinking blocks replayed verbatim... ]}
```

`messages` has to carry the whole history, thinking blocks included and untouched. Run this on a test slice, since setting the field turns enforcement on.